Roughly half of an engineering workforce of more than 4,000 people was the intended reach for Claude at one global delivery company. The approximately 50% figure was a stated goal, set out alongside plans for a Claude-based tool stack tailored to the company's internal infrastructure. The company was Delivery Hero, a group of local delivery brands founded in 2011, as reported in its Claude customer story.